**A Zoom Client View session in sequence**

This timeline follows one participant through a meeting embedded with Client View, the full-page mode of the Zoom Meeting SDK for Web, and notes the options and events at each stage. The details come from the zoom-meeting-sdk-web skill in the partner-built Zoom plugin of Anthropic's knowledge-work-plugins repository. Options are passed to `ZoomMtg.init()`, and events are subscribed to by name:

```javascript
ZoomMtg.inMeetingServiceListener('onUserJoin', (data) => {
  console.log('User joined:', data);
});
```

**Before entry.** The A/V preview appears unless `disablePreview`, false by default, is set to skip it.

**While joining.** `onJoinSpeed` supplies join performance metrics, which are useful for performance monitoring dashboards. `onUserIsInWaitingRoom` covers the waiting room, and `onUserJoin` reports arrivals.

**On arrival.** `defaultView` selects `'gallery'`, `'speaker'` or `'multiSpeaker'`. The meeting number and topic are shown because `showMeetingHeader` defaults to true. The options that would hide the invite button, the record button and the join audio option, namely `disableInvite`, `disableRecord` and `disableJoinAudio`, each default to false.

**During the meeting.** Chat messages arrive through `onReceiveChatMsg`, recording status through `onRecordingChange`, screen sharing changes through `onShareContentChange` and user updates through `onUserUpdate`. Transcription messages come through `onReceiveTranscriptionMsg`, provided that "save closed captions" is enabled.

**At departure.** `onUserLeave` reports a user leaving, and the browser is redirected to the `leaveUrl` given to `ZoomMtg.init()`.